**Path-only rule in Claude Tag, without naming hosts?**

*Java shop here. I'd like to skip `hosts` and define a domain entry purely by URL path.*

That shape isn't available. In the Claude Tag API (beta, Claude Enterprise organizations only), the `match` object, which selects the requests that a domain entry applies to, requires `hosts` for allow entries and block entries alike.

The path list is the optional one. Leave out `path_patterns` when adding an entry and it defaults to every path, for both kinds. Sending `null` also matches every path:

```json
{
  "match": {"hosts": ["example.com"], "path_patterns": null},
  "action": {"type": "block"}
}
```

The Java SDK spells the field `pathPatterns`, as PHP does, while C# and Go use `PathPatterns`.